**Choosing which plugins may push messages**

Yuki administers Claude Code for a site reliability group and wants to decide exactly which plugins can push channel messages, using her own list instead of the stock one. The managed setting `allowedChannelPlugins` does this. It replaces the default list of plugins allowed to push channel messages, so what she writes becomes the list, and any plugin from the default set that she still wants has to appear in hers.

The key has a prerequisite: it requires `channelsEnabled: true`. Yuki delivers `allowedChannelPlugins` through managed settings, which reach machines as server-managed settings, an MDM policy, or a `managed-settings.json` file, and she confirms that `channelsEnabled` is `true`.